The Message Batches workflow in the Anthropic Python SDK runs in four steps. First, the program prepares a list of `Request` objects, each holding one Claude Messages API request. Second, it submits the list. Third, it polls until processing has ended. Fourth, it iterates over the results.

```python
import time

# 1. requests is a prepared list of Request objects
# 2. Create
batch = client.messages.batches.create(requests=requests)

# 3. Wait
while True:
    batch = client.messages.batches.retrieve(batch.id)
    if batch.processing_status == "ended":
        break
    time.sleep(10)

# 4. Collect
for result in client.messages.batches.results(batch.id):
    print(result.custom_id, result.result.type)
```